Building a feature and reviewing it for security demand different views of the code: the builder relies on architectural context and feature requirements, and the reviewer should look freshly and only at vulnerabilities. For a newly implemented payment processor, Anthropic suggests the instruction "use a sub-agent to perform a security review of that code." Multistep workflows of this kind, with a distinct perspective per phase, are where Anthropic's guide "Using CLAUDE.md files" (November 25, 2025) says Claude Code subagents work best.